Over the years, the platform team at an online bookstore has collected several internal certificates into one bundle file. An engineer who is giving Claude access to the private inventory service plans to upload that whole bundle as the trust anchor.

A bundle is the wrong shape for an MCP tunnel in Claude Enterprise. The certificate authority (CA) file must contain one PEM-encoded certificate, and its maximum size is 8 kB. Several certificates joined together break the one-certificate rule, and a certificate in another encoding breaks the PEM rule.

The engineer should put a single CA certificate in its own PEM file and confirm that the file is at most 8 kB. That certificate also has to be a private, self-signed root dedicated to the tunnel, so a root that the bookstore uses for other services doesn't qualify.